**Version requirement for `store.readiness_grace_seconds`**

`store.readiness_grace_seconds`, the Claude apps gateway setting that keeps replicas reporting ready through a short Postgres outage, requires Claude Code v2.1.282 or later on the gateway server. An earlier gateway refuses to start when it finds the key. For that reason, upgrade every replica first and add the setting afterward.